**Q: What does `/ai-inventory` (ai-governance-legal plugin) include under policing, borders and courts?**

Those are the last three of the eight high-risk areas in the skill's summary of EU AI Act Annex III, which is to be verified against the current text of the Act.

- **Law enforcement (area 6):** risk assessment, polygraphs, deepfake detection, reliability of evidence and profiling.
- **Migration, asylum and border control (area 7):** risk assessment, travel document verification and examination of applications.
- **Administration of justice and democratic processes (area 8):** research and interpretation, and influencing elections.

For a system that matches any of them, the skill tells Claude to assign the tier `high_risk` and note the Annex III area and subsection.